**Q: My `PermissionDenied` hook in Claude Code is broken. I refused a permission prompt and nothing was logged. Doesn't it catch every denial?**

The hook is behaving as designed. `PermissionDenied` is tied to the auto mode classifier and runs when that classifier denies a tool call. Three other kinds of refusal never trigger it: you denying a permission dialog yourself, a `PreToolUse` hook blocking the call, and a `deny` rule matching. Refusing the prompt by hand is the first of those, so an empty log is the expected result.

If a real auto mode denial also goes unlogged, look at the matcher. `PermissionDenied` matches on tool name and takes the same values as `PreToolUse`, so a matcher of `Bash` selects denied Bash calls.